Amara, an ecologist, always asks AI tools for the same bar charts and scatter plots she could draw herself, because those are the figures she knows how to describe.

Lesson 33 of AI Fluency for Scientists, a beta course on Claude Academy, targets this habit. The 5-minute lesson is titled "Push the visualization capabilities: ask what it can show you." It teaches that AI can make things a scientist would not have the time or the skills to make, such as detailed 3D renderings, animations and interactive figures.

Its key takeaway is that you can't ask for what you don't know is possible, so you should ask an AI what it could make before telling it what to make. In the exercise, Amara would attach an open dataset, ask Claude for ideas, and have it build one.